**Refreshing stale checks after a policy fix merges**

Open GitHub pull requests may keep an outdated result after you merge a fix to a policy file that Claude Approvals, the check reporting who still has to approve, had refused. Give it five minutes. For every open pull request where the check still hasn't changed, post the comment `@claude approvals rerun`. Pull requests from forks need two extra steps: read the change before commenting, and include the full SHA of the latest commit.